**Implied Returns Check in initiating-coverage Task 3**

The Implied Returns Check is the last of seven sanity checks in Task 3 (Valuation Analysis) of the initiating-coverage skill in anthropics/financial-services. It poses two questions. The first is what IRR, or internal rate of return, results from moving from the current price to the price target over 12 months. The second is whether that return is consistent with the recommendation rating given to the stock.